Looking over her prospect list, Yuki, a specialty coffee wholesaler, notices that some email addresses are flagged. She sends invoices and order confirmations from the same domain and asks why these rows are held apart.

The grow-pipeline skill in Anthropic's Small Business plugin distinguishes verified addresses from inferred ones. Prospects whose email address was inferred rather than verified are flagged and approved as their own group, and the skill says not to send to them in the same batch as verified addresses.

Its stated reason is that bounces at volume damage the owner's sending domain for months, and that damage reaches their real customer mail. For Yuki, a yes to the verified batch leaves the inferred group waiting, and she makes a separate decision about whether to send to it.